An Excel model that backs the EBITDA bridge accompanies the written plan, which is delivered as either a Word document or a PowerPoint deck. Six parts make up that document: an executive summary limited to one page, a chart of the EBITDA bridge, a page of detail for each value creation lever, a timeline for the 100-day plan, a dashboard of key performance indicators and an accountability matrix of who owns what. These outputs are defined by value-creation-plan, a private equity skill in Anthropic's anthropics/financial-services repository.